The reasoning behind an agent's output at an investment firm is kept on record, because agents log it along with what they produce. Two further measures apply to Claude Code, which runs with sandboxing and with per-user attribution. Anthropic lists these practices in its guide "The AI investment firm," under the control titled "Everything is recorded."